**Q: We need to sort a few million support tickets into categories through the Claude API. Which model is cheap and quick enough for that?**

Claude Haiku 5.5 is built for this kind of job. It is the current Haiku model, the fast and low-cost option for high-volume work where latency matters. Classification is one of its typical uses, along with routing, extraction and sub-agent tasks, where a larger agent hands off a smaller piece of work.

Haiku 5.5 is the successor to Claude Haiku 4.5. Its limits are generous for a low-cost model: the context window holds 1M tokens, and maximum output is 128K tokens. When someone simply asks for "Haiku," Claude Haiku 5.5 is the default model to reach for.